Null means different things for two fields of a Claude Managed Agents (beta) scheduled deployment. Sent as `budget`, it removes the spending cap on each run. Sent as the async tools setting, it is rejected with a 400 error. To stop using async tools, give an explicit value instead, and expect the effect on the next run, since sessions copy the setting when they start. The update to send is `async_tools` set to `{"type": "disabled"}`.